Whether a project's shared `.claude/settings.json` switches on a marketplace-installed Claude Code plugin is reported as `projectEnabled`, available from Claude Code v2.1.285. Which project owns an install is reported as `projectPath`, and only installs at `project` or `local` scope have it. The times a marketplace install was installed and last updated are reported as ISO timestamps in `installedAt` and `lastUpdated`; other kinds of plugin lack them. All four come from `claude plugin list --json`.

```bash
claude plugin list --json
```